Zero, two or three: that is how many versions of one Claude model family a platform lists for the beta browser and computer use toolsets in the Python and TypeScript SDKs. Microsoft Foundry (hosted on Azure) and Claude Platform on AWS have zero. Amazon Bedrock has two, 5.1 and 5. All three, with 5.2 added, are on Microsoft Foundry (hosted on Anthropic), the Claude API, and Claude Models on Google Cloud in both its Anthropic managed and Google managed forms. The family with this pattern is Claude Mythos.